Resubmitting is the wrong response when a connector you sent for review of **Continue with Claude** (beta) still shows its dialog box only on the test page. It may already have passed and be waiting for Anthropic to switch the dialog box on, and Anthropic support can tell you if so. During that wait, the connector's row in the Claude Console reads **Test link only** under **Sign-up with Claude**.